Look for a reapplication time on the page if Anthropic declined your Enterprise Frontier Safeguards (beta) application or your earlier approval ended. Finding one means that you hold off until then, after which you click **Apply again**. Finding none means that the path forward is **Contact support**. In both situations, the application's page in the Verification Portal displays the same status text: **Not eligible yet**.